"We're on Bedrock already, so changing the model is a one-line edit," a developer of a warehouse inventory assistant wrote in a pull request that swaps in Claude Opus 5.6. The reviewer asked which endpoint the new model runs on.

On Amazon Bedrock, Claude Opus 5.6 and Claude Sonnet 5.6 are served on the `bedrock-runtime` endpoint only, unless Anthropic's docs add Mantle for them. That endpoint has its own limits, so the developer needs to read Anthropic's page for `bedrock-runtime` and compare what it lacks with what the assistant uses.

One known limit concerns automatic prompt caching. A top-level `cache_control` returns a 400 error on `bedrock-runtime`, so requests there need explicit cache breakpoints. Claude Fable 5.2 and Claude Mythos 5.2 are also served only on this Bedrock endpoint.